While chasing a problem last week, Carlos added an extra option to the shell alias he uses to launch Claude Code, then forgot about it. Today every add-on he has installed is missing. It isn't one broken item; the whole set is gone.

The breadth of the symptom is the clue. When no installed plugin loads at all in Claude Code, including plugins that carry mods (code that adds commands, drawings or behavior changes), the session was started with the `--safe-mode` flag. His alias expands to:

```bash
claude --safe-mode
```

The fix is to start Claude Code without that flag. Carlos removes it from the alias and launches a new session with plain `claude`.